`/scaffold-commerce-agent` is a command of commerce-builder, a Claude Code plugin in the GitHub repository `anthropics/commerce-agents`. It interviews a developer about their stack before scaffolding a shopping agent, a merchant agent, or both. The command tells Claude to leave three topics out of that interview: scale, cost and model tier. Its stated reason is that the config defaults hold until evals say otherwise, so those settings are not decided during scaffolding.